**What to send when creating a memory on Amazon Bedrock**

A new memory in a memory store is described by what it says and where it lives, since a memory is a text document at a path. When you call the beta Create a Memory endpoint of the Claude API on Amazon Bedrock, both travel in the request body. The location, a string such as `/projects/foo/notes.md`, goes in `path`. The UTF-8 text, typed as string or null, goes in `content`.

```json
{
  "content": "content",
  "path": "/projects/foo/notes.md"
}
```